`workflow_run.*` events, such as `workflow_run.created` and `workflow_run.status_ended`, are how a client follows a dynamic workflow run in Claude Managed Agents (beta). They arrive on the stream of the session's primary thread, and a request that lists the session's events returns them as well. No webhooks exist for them. The workflow itself stays out of the client's view, and so do the calls the agent makes to start and manage runs.